**Estimating spend for Claude Mythos Preview with shell access. What's the fixed overhead per call?**

On Claude Mythos Preview, the bash tool definition adds 325 input tokens to each request that includes it. Claude 4.7 and later models carry the same figure. The definition is the entry you place in `tools`:

```python
tools=[{"type": "bash_20250124", "name": "bash"}]
```

That number is only part of the fixed overhead. A per-model tool use system prompt applies whenever any tool is present in the request, and the 325 tokens come on top of it. Variable usage is separate again: command output, error messages and large file contents returned to Claude consume further tokens. For Claude 4.6 and earlier models, the definition costs 244 tokens instead.